Key and bucket ownership is what a company settles when it chooses its path for offering Enterprise Frontier Safeguards (EFS) to customers on Claude Platform. The choice is listed among the prerequisites because two later steps depend on who holds the encryption key and the storage bucket: step 3, connecting the bucket, and step 4, creating the workspace that has EFS on. When all customers hold their own key and bucket, the company skips both steps.